Two dependency entries, at matching version 3.27.0, prepare a Java build for Claude in Amazon Bedrock (`bedrock-mantle`). With Maven they are written as follows:

```xml
<dependency>
    <groupId>com.anthropic</groupId>
    <artifactId>anthropic-java</artifactId>
    <version>3.27.0</version>
</dependency>
<dependency>
    <groupId>com.anthropic</groupId>
    <artifactId>anthropic-java-bedrock</artifactId>
    <version>3.27.0</version>
</dependency>
```

Gradle users declare the same pair as `implementation("com.anthropic:anthropic-java:3.27.0")` and `implementation("com.anthropic:anthropic-java-bedrock:3.27.0")`. A build that lists the first artifact alone is missing the Bedrock-specific one, `anthropic-java-bedrock`.